# Worked example: escaping contract text before it enters a spreadsheet

The tabular-review skill of Anthropic's corporate-legal plugin, in the claude-for-legal repository, copies verbatim contract quotes into Excel, Google Sheets or CSV output. Its Google Sheets spec requires that this text be neutralized before any cell is written. Two cases show why.

## Case 1: an innocent clause

A contract clause begins "- The parties agree..." and is written to Sheets unchanged. Sheets tries to parse the leading `-` as a formula, and the cell renders as a formula error. The spec calls this a real failure mode. The fix is a single quote (`'`) in front of any verbatim quote that starts with `=`, `+`, `-` or `@`:

```
'- The parties agree...
```

## Case 2: text that would execute

Formula injection means planting text that a spreadsheet runs as a formula. The skill treats counterparty-sourced text as attacker-controlled, and it names contract quotes, party names, registered agent data and CLM (contract lifecycle management) exports. The same prefix disarms such text:

```
'=SUM(A1:A10)
```

The cell now displays `=SUM(A1:A10)` as text and does not execute it.

## Which cells need the prefix

Every cell holding text from a document, a tool result or a user paste is covered. Column headers that Claude controls and values that it computes are safe.

## One more step for CSV

CSV output must also escape embedded commas, double quotes and newlines, using RFC 4180 quoting.

The skill states that this defense "is not optional." Its reasoning is that a spreadsheet which triggers a macro or exfiltrates data via DDE (Dynamic Data Exchange) when the user opens it in Excel is a supply-chain attack on that user.